A smart-building company wrote its own function that unlocks meeting-room doors and exposed it to an agent. The handler is a few lines long: when the agent requests the function, the code fires it immediately.

That handler skips a step. Permission policies in Claude Managed Agents (beta) control which calls can run across the agent toolset, MCP toolsets, and custom tools. A custom tool like the door function differs in one respect: your application runs it, not the platform. The application therefore has to check each call's outcome before running it, and act only on calls that are permitted to run.

The default matters here as well. In the API, custom tools default to `always_allow`, meaning calls run without a check. The other policies are `always_ask`, where each call waits for approval, and `auto`, where the server allows, denies, or asks.